A console report of a Claude API Message Batch is readable only when each line says which request it belongs to, since the results can show up in any order. In Ruby, loop over the entries, assign `entry.result` to a local variable, and prefix the output with `entry.custom_id`, the identifier chosen for that request. The entries come from the Claude Ruby SDK call `client.messages.batches.results_streaming(batch.id)`.

```ruby
client.messages.batches.results_streaming(batch.id).each do |entry|
  result = entry.result
  next unless result.type == :succeeded
  puts "[#{entry.custom_id}] #{result.message.stop_reason}"
end
```